**Q: We re-run retrieval every few turns and overwrite the document block in our cached system prompt. Safe on every Claude model?**

Not on all of them. On Claude models with preserved thinking, a Messages API request that edits earlier content can fail with a 400 error when it sends thinking blocks back. Overwriting the RAG documents in the middle of a conversation is such an edit.

During a conversation on those models, leave the earlier content as it is and send the changes in a new message instead.

Appending also suits prompt caching. With `cache_control` breakpoints on tools, instructions, documents and conversation, replacing the documents leaves only the tools and instructions segments reusable, whereas adding a new turn without touching earlier content reuses all four segments.